In the `k12-lesson-differentiation` skill from Anthropic's `anthropics/k12-teacher-skills` repository, sentence supports placed at the top of a below-tier document must be introduced universally. A below-tier document is the student page for the group below proficiency level in a tiered lesson. The skill gives Claude the wording to use, "You can use these sentence supports:", and the wording to avoid, "Use these if you get stuck."